`## Company profile` is, by convention, the first block of the practice profile file used by the `ai-governance-legal` plugin in Anthropic's claude-for-legal repository. That file is located at:

```
~/.claude/plugins/config/claude-for-legal/ai-governance-legal/CLAUDE.md
```

Users who also run other `-counsel` plugins can copy this block across rather than re-entering the same context.